An architect at an insurance startup, Nadia, has to sketch on a whiteboard what happens from the moment something occurs to the moment her user hears about it.

Anthropic's guide "Building always-on agents" describes the sequence for a custom build. Every run, one brief period of work, starts with an event from the inbox, whether a user message, a webhook, or a timer. A worker, usually a background service, picks up the event, kicks off a run, and wakes the agent in a new or existing session, the transcript of messages and tool calls.

The agent reads its memory to get a baseline, works within its permissions to take actions, and updates memory with anything it has learned. Once the run is finished, the agent pushes a row to the outbox, a table of outgoing messages, and a dispatcher delivers the message to the user.